Several developers on Lucas's team have both a personal claude.ai account and a company one, and some sign in to Claude Code with the personal account out of habit. As administrator, he wants logins kept inside the company's organization.

Claude Code needs two keys together for this. `forceLoginMethod` restricts the kind of account, and `forceLoginOrgUUID` names the Anthropic organization that claude.ai logins must belong to. Lucas sets them in managed settings, the settings his organization deploys:

```json
{
  "forceLoginMethod": "claudeai",
  "forceLoginOrgUUID": "xxxxxxxx-xxxx-xxxx-xxxx-xxxxxxxxxxxx"
}
```

The method key alone selects claude.ai sign-in but names no organization. Location matters as well: in a settings file that is not a managed source, Claude Code does not check which organization a login belongs to. `forceLoginOrgUUID` accepts a single UUID for one organization or an array for several.